Reviewing a pull request for a real-estate listing assistant, a senior developer spots this comment: "We pin Claude Opus 5, so reasoning from our partner's imported chats is never discarded." The author had checked which models have preserved thinking, the feature that determines which thinking blocks from earlier turns a model can use, and Claude Opus 5 wasn't there.

The check was right, but the conclusion is wrong. Claude Opus 5 isn't listed with preserved thinking, yet a separate list names the models subject to the account-standing rule, and Claude Opus 5 is on it. If a request to Claude Opus 5 contains a thinking block that another account produced, and that account is no longer in good standing, the API can drop the block. The request still succeeds, and Claude Opus 5 answers without that reasoning. The reviewer asks for the comment to be corrected.